**Q: What slash commands come with hookify?**

Anthropic's hookify plugin, which creates custom hooks from markdown rule files, provides four commands:

- `/hookify` creates hooks, either from analysis of the conversation or from explicit instructions.
- `/hookify:help` shows the plugin's help.
- `/hookify:list` lists all configured hooks.
- `/hookify:configure` enables or disables existing hooks interactively.

In practice, `/hookify` is the one for adding something new, for example `/hookify Warn me when I try to use rm -rf`. To see what is already set up, run `/hookify:list`, and to switch an existing hook on or off interactively, run `/hookify:configure`.